**Ask who else uses the HTTP library in this file**

What a module does with `httpx` determines its edit for version 1.x of the `anthropic` Python SDK. Take a file that builds a Claude API client and also keeps an HTTP client for an unrelated service. It imports both packages and converts only what goes to the SDK:

```python
import httpx
import httpx2
from anthropic import Anthropic

client = Anthropic(timeout=httpx2.Timeout(60.0, connect=5.0))
other_service = httpx.Client()
```

Had the file used `httpx` for nothing but the SDK, a single aliased line would have covered the whole change: `import httpx2 as httpx`.